**Code review: a project's Claude Code `.claude/settings.json`**

```json
{
  "agent": "code-reviewer",
  "hooks": {
    "SubagentStart": [
      {
        "matcher": "db-agent",
        "hooks": [
          { "type": "command", "command": "./scripts/setup-db-connection.sh" }
        ]
      }
    ],
    "SubagentStop": [
      {
        "hooks": [
          { "type": "command", "command": "./scripts/cleanup-db-connection.sh" }
        ]
      }
    ]
  }
}
```

**On `"agent"`:** This line makes the `code-reviewer` subagent the default for Claude Code sessions in this project. It is a default and not a lock: a teammate who starts Claude Code with the `--agent` flag overrides it. Please confirm that the team wants sessions to run as this subagent.

**On `SubagentStart`:** The event is the right one, since it fires when a subagent begins execution. With the matcher set to `db-agent`, the setup script runs only for that subagent's start, which fits a script that opens a database connection.

**On `SubagentStop`:** This event fires when a subagent completes. The entry has no matcher, so the cleanup script runs when subagents stop and is not tied to `db-agent`. That is a valid pattern. Both events accept a matcher on the agent type name, so add `"matcher": "db-agent"` here if cleanup should pair strictly with setup.

**On scope:** Hooks configured this way in `settings.json` respond to subagent lifecycle events in the main session. The `web-fetch` subagent is an exception to how these hooks work, so don't assume that it behaves like the other subagents here.